**Q: Do I have to base64-encode every picture I send to Claude? And which formats work?**

Base64 is one of three options. In the Claude Messages API, an image content block has `type: "image"` and a `source` object. The source's own `type` is `base64` (with `data` and `media_type`), `url` (with a `url` string) or `file` (with a `file_id` string). For a `base64` source, `media_type` is `image/jpeg`, `image/png`, `image/gif` or `image/webp`.

A URL-based block looks like this:

```json
{"type": "image", "source": {"type": "url", "url": "https://example.com/chart.png"}}
```

A base64 block, with a placeholder for the encoded bytes, looks like this:

```json
{"type": "image", "source": {"type": "base64", "media_type": "image/png", "data": "<base64 data>"}}
```

Either one goes in a message's `content` array.